**Advice column: "I want Claude to watch event listings for me"**

*I write Python and plan an agent on Claude Opus 5.6 that visits public event pages for hours, using a custom notes-lookup tool along the way. What should I know first?*

Begin with hosting. Browser use on the Claude API is a client-side tool: your application runs the browser, and Claude drives it. Claude Opus 5.6 qualifies, since support covers Claude Opus 4.8 and later, Sonnet 5 and later, Haiku 5.5, and Fable and Mythos models. Managed Agents does not offer the tool, so rule that route out.

Next, choose how much to write. Python and TypeScript developers should start with the SDK's browser toolset class (beta), which the SDK's tool runner can drive. The alternative is to handle the `browser_toolset_20260801` calls in your own code.

You may be tempted to pull dates out of pages with a script. The member tool for that, `javascript_exec`, is off until you enable it:

```json
{"type": "browser_toolset_20260801", "configs": {"javascript_exec": {"enabled": true}}}
```

Do so only if the code executing the calls implements it and the task needs it. Scripts run with the page's full privileges, which limits this member to sessions holding no credentials. A browser logged in to a ticketing account is the wrong place for it.

Finally, long runs often lead people to context editing (beta `context-management-2025-06-27`), which clears old tool results. Claude Opus 5.6, like Claude Sonnet 5.6, is given no notice before that happens. Either test that it saves what it needs to memory in time, or name your notes-lookup tool in `exclude_tools`.